**Do I have to bring my own bucket for Enterprise Frontier Safeguards? Where do I set it?**

Yes, Enterprise Frontier Safeguards (EFS, in beta) requires one. The arrangement is called customer-owned storage: your Sealed Safety Data (prompts, responses and model reasoning encrypted in Anthropic's format) is kept in a bucket in your own cloud account. That bucket is the workspace's Safety data bucket. To choose it, open the workspace's Data retention page in the Claude Console (https://platform.claude.com/data-controls/retention) and select the bucket under **Sealed Safety Data storage**. On Claude Platform it can be in Amazon S3 or Google Cloud Storage. A workspace that stops using customer-owned storage leaves EFS.